**Writing a throwaway `main()`:** All I want is a sanity check that the Anthropic Java SDK emits OpenTelemetry spans. Which exporter dumps them to the terminal, and is there cleanup at the end?

**Answer:** Use `LoggingSpanExporter`, which prints each span to the console. Wrap it in a `SimpleSpanProcessor` and attach that to `SdkTracerProvider.builder()` with `.addSpanProcessor(...)`. For cleanup, call `tracerProvider.close()` once the traced calls are done.

```java
var tracerProvider = SdkTracerProvider.builder()
    .addSpanProcessor(SimpleSpanProcessor.create(LoggingSpanExporter.create()))
    .build();
OpenTelemetrySdk.builder()
    .setTracerProvider(tracerProvider)
    .setPropagators(ContextPropagators.create(W3CTraceContextPropagator.getInstance()))
    .buildAndRegisterGlobal();

var client = AnthropicOkHttpClient.fromEnv();
// ... make calls ...
tracerProvider.close();
```

Keep the registration ahead of the first call you want traced, as shown.